Client and server settle on a protocol version request by request in the Model Context Protocol (MCP), version `2026-07-28`. The client declares the version of each request in the `_meta` field `io.modelcontextprotocol/protocolVersion`, and it can look up the versions that the server accepts in the `supportedVersions` list returned by `server/discover`. When the declared version is one that the server lacks, the request is rejected, the rejection names the supported versions, and the client tries again with a mutually supported one. That rejection is an `UnsupportedProtocolVersionError`.